# Silent Failures in the Long-Horizon Coding Agent Demo

The GitHub repository anthropics/riv2025-long-horizon-coding-agent-demo, built for AWS re:Invent 2025 and now archived, holds an autonomous agent that builds full-stack applications from GitHub issues using AWS Bedrock AgentCore and the Claude Agent SDK. Its LEARNINGS.md records what went wrong when the project was deployed to a new AWS account. Several of those failures gave no visible error.

One cause sat in logging. The `AgentCoreCloudWatchPolicy` generated by the CDK stack granted `cloudwatch:PutMetricData` and nothing under `logs:*`. The OTEL exporter, configured to write to CloudWatch Logs, could neither create the log group nor write events, and it failed quietly. Container errors were completely invisible, and the document says this made every subsequent debugging step much harder.

That gap hid the primary cause of the first session producing zero code. The generated `AgentCoreBedrockInvokePolicy` allowed only `arn:aws:bedrock:<REGION>::foundation-model/anthropic.*`. The default model, `us.anthropic.claude-opus-4-6-v1`, is a cross-region inference profile whose prefix is `us.anthropic.*`, and `anthropic.*` does not match it. `InvokeModel` calls were denied access and no one saw the error.

Sessions could also silently never start. Running `make update-runtime-env` from a shell that exported the wrong `AWS_REGION` wrote that region into the runtime's environment. Secrets Manager lookups broke, `get_github_token()` returned `None`, and the handler yielded an error and returned at once. It left no GitHub comment, no SSM write and no CloudWatch logs, since OTEL never ran long enough to export.

The container image has a similar trap. AgentCore runs on Graviton, so an image built without `--platform linux/arm64` comes out as amd64 and fails to start, with no error surfaced to GitHub or CloudWatch.